Opus, Sonnet and Haiku models that support the Claude Platform web search tool, which gives access to real-time web content, are these:

- Opus: `claude-opus-5-6`, `claude-opus-5-5`, `claude-opus-5`, `claude-opus-4-8`, `claude-opus-4-7`, `claude-opus-4-6`, `claude-opus-4-5-20251101`
- Sonnet: `claude-sonnet-5-6`, `claude-sonnet-5-5`, `claude-sonnet-5`, `claude-sonnet-4-6`
- Haiku: `claude-haiku-5-5`, `claude-haiku-4-5-20251001`

Dynamic filtering of results, in `web_search_20260209` and later, is available with Claude 4.6 and later models and Claude Mythos Preview.